An acquirer that has just closed a deal in the space may be hungry for more or may be tapped out, which is the reason to research recent M&A activity when compiling potential buyers. Direct competitors of the target raise a separate question, antitrust, and any that might face regulatory issues should be flagged. Both checks appear among the important notes of buyer-list, the skill for sell-side buyer universes in the Investment Banking plugin of anthropics/financial-services, Anthropic's GitHub repository.